The `skills` and `multiagent` parameters of Update Agent (`POST /v1/agents/{agent_id}`, Claude Managed Agents beta) are both full replacements. `skills` is an array that replaces all of the agent's skills, and it is cleared with an empty array or null. `multiagent` is the multiagent orchestration configuration, and it is cleared with null. Omitting either parameter preserves the value that the agent already has.